Jonas, an analyst, signs in to Claude Enterprise in Claude Desktop, but his earlier work from the cloud provider setup never arrives. He looks for **Import** under **Settings > Privacy** and can't find it. His IT colleague sees this line in `main.log` every time the app opens:

```
Cowork is not in host-loop mode
```

These signs mean that tasks in Claude Enterprise run only in the VM sandbox, and the migration waits while that is so.

The colleague checks the policy or profile for `requireCoworkFullVmSandbox`. If the key is there, she removes it, then has Jonas quit Claude fully and open it again. The exception is an organization that needs tasks to run only in the VM sandbox, which keeps the key. If the policy or profile doesn't contain the key at all, the next step is to ask the Anthropic account team.